A QA engineer wants to hand Claude Code a flaky test from her shell and get her prompt back while it works. She first tries passing the task as a `-p` value together with `--bg`, and the command is rejected.

The flag that starts a session straight in the background is `--bg`, or `--background` in long form, and it takes the prompt as the positional argument:

```bash
claude --bg "investigate the flaky SettingsChangeDetector test"
```

The result is a background session, a full conversation that runs without a terminal attached and appears in agent view, which is opened with `claude agents` and is in research preview.

Claude Code refuses `--bg` combined with `-p` or `--print` before any session is created. The reason is that `--print` never starts the interactive session that `claude agents` attaches to.